In the portfolio-monitoring skill from Anthropic's anthropics/financial-services repository, the first step is titled "Ingest Financial Package". It has Claude accept the user's portfolio company package as an Excel workbook, PDF or CSV and extract revenue, EBITDA, cash balance, debt outstanding, capex (capital expenditure) and working capital. Claude is then told to identify the reporting period and compare it with the prior period and with the budget or plan.